**Q: Zoom RTMS keeps sending me `msg_type: 12`. What is it, and do I have to do anything?**

That is a Keep Alive Request, the RTMS heartbeat, and you must answer it. As soon as it arrives, send back `msg_type: 13` (Keep Alive Response) carrying the same timestamp that you received:

```javascript
ws.send(JSON.stringify({
  msg_type: 13,
  timestamp: receivedMessage.timestamp
}));
```

RTMS runs two WebSocket connections, signaling for control and media for the audio, video and transcript data, and both of them require heartbeat responses, so each socket needs this handler. The RTMS guide in the Zoom plugin for Claude (in `anthropics/knowledge-work-plugins`) marks this requirement as critical and warns that failing to respond means the connection is closed.